Smart Reports is an item in Claude's Analytics sidebar. Picking it brings up a list of reports, with finished ones marked Ready. The reports themselves belong to a beta feature for Enterprise plans, announced by Anthropic on September 10, 2026, that covers the work getting done with Claude, what it costs, and where sessions run into friction.